A student has written a function that spots messages from her thesis supervisor and wants the email-agent demo (in Anthropic's claude-agent-sdk-demos repository) to run it when mail arrives. Her file exports only that function, under a name she chose.

To become a listener, the demo's term for an event-driven TypeScript script, the file must export two things: `config`, the configuration of type `ListenerConfig`, and `handler`, an async function that executes when the listener is triggered. The `ListenerModule` type spells out the pair:

```typescript
export interface ListenerModule {
  config: ListenerConfig;
  handler: (data: any, context: ListenerContext) => Promise<void>;
}
```

She renames her function to `handler` and adds the missing export:

```typescript
export const config: ListenerConfig = {
  id: "supervisor_watcher",
  name: "Supervisor Watcher",
  enabled: true,
  event: "email_received"
};

export async function handler(email: Email, context: ListenerContext): Promise<void> {
  if (!email.from.includes("supervisor")) return;
  await context.notify(`Supervisor wrote: ${email.subject}`);
}
```